A `NameError` stops a craft brewery's script before it sends anything. The developer copied a snippet for generating tasting notes in bulk, kept `import anthropic`, and left out the other lines at the top, so Python has no idea what `Request` means.

Building requests for the Message Batches API in Python uses two types from two different modules. `MessageCreateParamsNonStreaming` comes from `anthropic.types.message_create_params`, and `Request` comes from `anthropic.types.messages.batch_create_params`:

```python
import anthropic
from anthropic.types.message_create_params import MessageCreateParamsNonStreaming
from anthropic.types.messages.batch_create_params import Request

client = anthropic.Anthropic()

batch = client.messages.batches.create(requests=[
    Request(
        custom_id="stout-1",
        params=MessageCreateParamsNonStreaming(
            model="claude-opus-5-6",
            max_tokens=16000,
            messages=[{"role": "user", "content": "Write tasting notes for an oatmeal stout"}]
        )
    )
])
```

Each `Request` is given two values. `custom_id` is the developer's own label for that request, and `params` holds the Messages API settings, such as the model, the token limit and the messages.